Whatever reviewer setting is chosen, a proposed rule that exceeds an agent's signed network ceiling never gets approved; it is rejected. Two other cases always wait for a human: a rule the prover is unable to decide, and a rule whose destination host and port appear in the profile's `revoked.txt`. These guarantees hold across all values of `review.mode` in the openshell-policy quickstart for NVIDIA OpenShell in anthropics/claude-quickstarts.